**`created_at`, `archived_at` and `display_color` in `anthropic_workspace`**

`created_at` and `archived_at` are read-only String attributes of the `anthropic_workspace` data source in the Anthropic Terraform provider. Each holds an RFC 3339 datetime string: the first records when the Workspace was created, and the second records when it was archived. For a Workspace that is not archived, `archived_at` is `null`. A third read-only String, `display_color`, is the hex color code that represents the Workspace in the Anthropic Console.